Forty engineers at a manufacturing firm need the same Claude add-on, and Marcus, who wrote it, does not want to pick each of them one at a time. He would rather give it to the whole set of people at once.

Whether he can depends on the firm's Claude plan. On Enterprise plans, a user can share a plugin with groups, but only once an admin turns group sharing on. On Team plans, plugins are shared with specific colleagues.

If the firm is on Enterprise, Marcus's first step is to ask an admin to allow sharing with groups. After that, he can share his plugin with a group, since it is one he created. If the firm is on Team, he shares the plugin with the engineers as specific people, the same way he would share a skill.